**Comparison: which Admin API requests need a beta header in Claude Enterprise**

The Admin API's user management beta for Claude Enterprise, announced by Anthropic on July 14, 2026, covers four kinds of object: members, invites, groups and custom roles. They differ in what the API can do with them and in whether a request must carry a beta header. A header is a named value sent along with a request, and the one required here is:

```
anthropic-beta: ce-user-management-2026-07-13
```

| Object | Operations in the beta | Beta header |
|---|---|---|
| Members | List them, find one by email address, change a role, remove someone | Not needed |
| Invites | Send and withdraw them | Not needed |
| Groups | Manage groups and who belongs to them | Required |
| Custom roles | Read them | Required |

The split puts members and invites on one side, and groups and custom roles on the other. A request that looks up a member by email address goes out without the header, as does one that withdraws an invite. A request that changes who belongs to a group must include it.

Roles appear on both sides of the line. Changing a member's role is listed among the member operations, which need no beta header. Custom roles themselves are listed with one operation only, reading, and reading them requires the header. The date inside the header value, 2026-07-13, is one day earlier than the announcement date and must be written as shown.